**Comment markers in Claude Slides and Claude Design**

A comment marker sits on the artifact for each comment left on a deck or a design, and it is named with the comment's author. Markers exist only while comment mode is on. To read comments from them, turn the mode on first: move focus to "Comment" in the header of the artifact panel and press Return or Space (Enter or Space on Windows). After that, Tab reaches the markers.